**Design note: what a federation rule grants to a GitHub Actions deploy job**

Our deploy workflow reaches the Claude API through workload identity federation (WIF), configured with Anthropic's Admin API in Python using an `org:admin` OAuth token. The federation rule is where access is defined. Here `issuer` is the registered GitHub Actions issuer and `sa` is the service account, both created beforehand.

```python
client.beta.organization.federation.rules.create(
    name="gha-deploy",
    issuer_id=issuer.id,
    match={"audience": "https://api.anthropic.com",
           "claims": {"repository_id": "<repo-id>", "repository_owner_id": "<owner-id>",
                      "ref": "refs/heads/main", "event_name": "push"}},
    target={"type": "service_account", "service_account_id": sa.id},
    workspace_id="wrkspc_...",
    oauth_scope="workspace:developer",
    token_lifetime_seconds=600,
)
```

The arguments fall into two groups. `issuer_id` and `match` say who qualifies. `target`, `workspace_id`, `oauth_scope` and `token_lifetime_seconds` say what a qualifying job gets: our service account, in one workspace, with the `workspace:developer` scope and a token lifetime of 600 seconds.

**Why `event_name` stays.** Pinning `ref` to `refs/heads/main` is not enough alone, because people outside the project can trigger certain other events on that branch. The `push` condition keeps those out.

**What the rule cannot do.** It does not tell one push-triggered job on main from another, and all of them match. Protecting main is therefore a required part of this design.

**Workspace membership.** Our rule uses a workspace other than the Default Workspace, so the service account has to be added with `client.beta.organization.service_accounts.workspaces.add(sa.id, workspace_id="wrkspc_...", workspace_role="workspace_developer")` before token exchange can work.